**`SELF_HOSTED_AGENT_PROXY_REDACT_HEADERS`**

`SELF_HOSTED_AGENT_PROXY_REDACT_HEADERS` lists headers whose values Claude Code's self-hosted Agent Proxy masks in the checks it sends to Anthropic. The check gets each listed header with `redacted-by-agent-proxy` as its value. The destination host still gets the real value, and so does the request hook, the optional executable that can block or answer requests.

```sh
SELF_HOSTED_AGENT_PROXY_REDACT_HEADERS=Cookie,X-Api-Key
```

Two exceptions apply. The setting doesn't cover GitHub traffic that the proxy relays, and in a request to one of Anthropic's own hosts, the real value still reaches Anthropic or the provider that serves the site.